Priya, a front-end developer, asked Claude to rework a checkout form in a cloud session from the Code tab of the Claude Desktop app. The work went well, and she decided to carry on in her terminal. When she opened the session in the Claude Code CLI, she got the message "Branch doesn't exist yet" and wondered whether her changes had vanished.

The message has a simple cause. In the Code tab, each conversation is a session, and a session can run on your own machine, in the cloud, or over SSH. Cloud sessions can create Git branches that your local machine doesn't have. Priya's laptop had never seen the branch that the cloud session made. She needs to copy the branch name from the session and fetch it locally:

```bash
git fetch origin <branch-name>
git checkout <branch-name>
```